A thread-menu reminder is one that you set from the menu of a thread in a Cowork project. It requires an organization that deploys Claude Desktop with its own model provider and has turned on the project coordinator, the feature that gives projects threads. When the reminder is due, Claude delivers it in the project's chat, and its message appears in a box. While the organization has scheduled tasks turned off, this is the only type of reminder that still comes.